**Q: Where do the signing keys for Claude Tag's identity tokens come from, and what should my server do if a token shows up with a key ID it hasn't seen?**

A: Anthropic's signing keys are in a JSON Web Key Set (JWKS), named by `jwks_uri` in the OpenID Connect discovery document:

```text
https://identity.anthropic.com/agents/jwks.json
```

Your authorization server must be able to reach `https://identity.anthropic.com` to fetch them. When verifying a Claude Tag identity token, accept ES256 only, and select the key by the token's `kid` (key ID). An unknown `kid` isn't grounds for immediate rejection: refetch the JWKS first, and reject the token if the key still isn't there after the refetch.